# Briefing: the API key, access and stack outputs in riv2025-long-horizon-coding-agent-demo

**Subject.** This briefing covers how the AWS CDK stack in anthropics/riv2025-long-horizon-coding-agent-demo handles the Anthropic API key for its Claude Code Agent, and which values an operator receives after deployment. The repository is archived and will receive no security patches.

**Security resources.** The infrastructure README names three. AWS Secrets Manager stores the Anthropic API key. Two IAM roles, one for task execution and one for the task itself, are created with least privilege. The network is the existing default VPC, used with security groups.

**A manual step remains.** Deploying the stack creates the secret without setting the key. The operator takes the secret's ARN, its AWS identifier, from the stack outputs and writes the value with the AWS CLI:

```bash
aws secretsmanager put-secret-value \
  --secret-id <AnthropicApiKeySecretArn> \
  --secret-string "your-api-key-here"
```

The README lists this as the first of its post-deployment steps.

**Outputs to record.** CDK prints six values once the deployment is done, and the README tells readers to save them because they are needed for deployment.

| Output | Meaning |
|---|---|
| AnthropicApiKeySecretArn | ARN of the secret, whose value is set manually |
| EcrRepositoryUri | Where Docker images are pushed |
| EcsClusterName | Name of the ECS cluster |
| EcsServiceName | Name of the ECS service |
| EfsFileSystemId | ID of the EFS filesystem |
| LogGroupName | CloudWatch log group |